**Editing or repairing a widget that Claude built**

When a home screen widget made with Claude for Android (beta; Pro, Max, and Ultra plans) needs an edit or a repair, the request can go in the original chat where it was created. It can also go on the widget's own page, reached with a tap on the widget anywhere outside its buttons or from Artifacts, where the box is labeled "Tell Claude what to change." A failed load, or a new version that won't install, may bring up another choice, "Fix with Claude."